**`allowed_domains` entries outside `allowed_hosts`**

In a `limited` Claude Managed Agents (beta) environment, the `allowed_domains` list of an enabled web tool is checked against the environment's `allowed_hosts`. If an entry falls outside `allowed_hosts`, creating a session fails with a 400 error, and so does a session update that adds such an entry. A session that a deployment starts, on its schedule or by a manual run, is created anyway. The tool then returns nothing from hosts outside `allowed_hosts`.